A brand protection manager at a footwear company handles only trademarks and dreads a setup questionnaire full of patent questions she cannot answer. She is installing the ip-legal plugin from the GitHub repository anthropics/claude-for-legal, which learns a team's practice through its cold-start-interview skill.

Part 2 of that interview, titled "Jurisdiction footprint" and estimated at 1-2 minutes, covers three subquestions: where the user's marks are registered, where their patents are granted, and where they enforce. The skill instructs Claude to ask all three in one batch. It also carries an exception that fits her case: if the user practices only one area, Claude asks only the relevant subquestion. A colleague who works across trademarks and patents would receive the three together in a single message, while she gets just the one that applies to her practice.